"Registered tools" is one of the three parts of the build plan produced by WebMCP Evaluator, a Claude marketplace plugin that reviews one public HTTPS page to make it ready for AI agents. This part lists the WebMCP tools that the reviewed page already registers. Every tool in the list carries one of three marks: keep, rename, or fix its description.